**Can Claude turn a competitor's materials into something my sales team can actually use?**

Yes. Claude Academy describes a competitive comparison workflow for Claude Cowork that does this. You give Claude the competitor's site, pricing page and recent announcements along with your own positioning doc. Claude reads their materials against your positioning and writes a structured comparison that says where you win, where you lose and where it is a draw. It produces two files: a PowerPoint deck for the sales team and an Excel workbook holding a feature-by-feature matrix. The workflow is aimed at marketing teams and is listed as a 10-minute task.